**A Claude Security scan flagged a bug and I opened a session to fix it. Was any of that checked by our hook? Same question for smart reports.**

The fix session was; the scan wasn't. Inference hooks, the Claude Enterprise feature that sends governed requests to your AI security server, don't cover Claude Security's hosted scans (beta) of your connected repositories. They do govern a session a user opens to fix a finding, along with the Claude Security plugin in Claude Code.

Smart reports split in a similar way. The model calls Anthropic makes to build a report aren't sent to your endpoint, while whatever a user types or uploads when creating the report is governed.